**Why deleting one agent removed others**

*We deleted the Claude Code agent for our Slack workspace and several channel agents disappeared along with it. Where can I see which ones went?*

Check the `ccr_agent_deleted` activity in the Claude API's compliance feed, `GET /v1/compliance/activities`. It records that a Claude Code agent was deleted, with that agent's ID in `agent_id`. Its `cascaded_agent_ids` array lists the agents assigned to individual Slack channels that the same request also deleted because `agent_id` was the agent assigned to their entire Slack workspace. The array is empty when no such agents were deleted. It is capped at 100 entries, and the boolean `cascaded_agent_ids_truncated` is true when the request deleted more agents than the array lists.